The `activity_types[]` filter belongs to the Activity Feed of the Claude Compliance API, available at `GET /v1/compliance/activities`. Its values are activity-type strings, each naming a kind of activity, and `claude_chat_created` is one of them. Calling the feed takes a key with the scope `read:compliance_activities` or the read-only audit scope `read:org_audit`; a valid key with neither receives a 403 `permission_error`.